Where do the charges go when Anthropic, rather than Google, operates Claude for your Google Cloud project? They appear on the Google Cloud bill, the same place as charges for Claude Models on Google Cloud (Google managed). The route differs: these charges are billed through Google Cloud Marketplace, which is the billing method for Claude Models on Google Cloud (Anthropic managed).